**Q: I wrote my parser assuming that `GET /v1/compliance/apps/code/artifacts` returns a plain JSON array of Artifacts, and it breaks. What does it actually return?**

The Compliance API's List Code Artifacts endpoint returns a JSON object, not a bare array. A successful (200) response has three top-level fields:

- `data` is the array of Artifact objects on this page.
- `has_more` is a boolean that says whether `next_page` is set.
- `next_page` is the pagination token for fetching the following page (a string or null).

A page can be short or even empty while more results remain, so your parser should accept a response like this:

```json
{
  "data": [],
  "has_more": true,
  "next_page": "cGFnZV90b2tlbl9leGFtcGxlXzE3MzQ1Njc4OTA="
}
```

Read the Artifacts from `data`, and stop only when `next_page` is absent.